**AWS GovCloud and resuming paused Claude turns**

A workload in AWS GovCloud can't resume paused Claude turns through Amazon Bedrock or Amazon Bedrock (bedrock-runtime), as neither option provides the feature there. Outside GovCloud both do, although bedrock-runtime requires InvokeModel and doesn't support Converse for it. Microsoft Foundry, Claude Platform on AWS, the Claude API and Claude Models on Google Cloud (Google managed or Anthropic managed) have it as well. On all of these platforms it is a beta named Resumable Messages, with the header `resumption-2026-10-08`.